**File transfers with connectors in Claude**

File transfers with connectors let Claude move files in both directions with an app you have connected. Claude can send a file to the app, such as uploading a presentation it just made to your cloud storage, and it can save a file the app offers, such as pulling in a contract so you can review it together. The feature is in beta. It is rolling out gradually on Pro, Max, and Ultra plans, stays off on Team and Enterprise plans until an owner turns it on, and will come to the Free plan later.